**Finding skills when the agent is not on the user's machine**

An API, a remote registry or bundled assets can each supply skills to an agent that is hosted in the cloud or runs in a sandbox. Such an agent requires one of these alternatives, or something like them, to carry out Agent Skills discovery, the step of locating available skills. The situation is simpler for an agent running locally, which finds skill directories by scanning the user's filesystem.